The self-rendered approach, which pairs `IZoomSDKRenderer` with raw data in the Zoom Meeting SDK for Windows, hands decoded video frames to the app so that the app draws them. The Zoom plugin's Meeting SDK (Windows) skill lists it as best for six kinds of work: custom rendering engines, video processing and effects, multi-window layouts, recording with overlays, streaming applications, and research or computer vision. The skill sits in the partner-built Zoom plugin of the anthropics/knowledge-work-plugins repository.